**Q: My Zoom UI Toolkit page loads but the session never joins. My gut says it's the token. Is that a sensible first suspect?**

A: It is. The Zoom plugin's `ui-toolkit/web` skill directs anyone whose session is not joining to check JWT authentication, and calls it the most common issue. The Zoom Video SDK UI Toolkit requires JWT authentication, and the token has to be generated on the server side; the skill marks that step as required. Start by looking at how your server produces the JWT and at the value your page hands to the toolkit in the `videoSDKJWT` config field.